**Self-test: Managed Agents configuration in the Go SDK**

Answer each item before reading the solution. All items concern Claude Managed Agents under `client.Beta` in Anthropic's Go SDK.

**1. Which union field attaches the agent toolset to an agent, and what does its value contain?**

Inside an `anthropic.BetaAgentNewParamsToolUnion` entry, set `OfAgentToolset20260401: &anthropic.BetaManagedAgentsAgentToolset20260401Params{...}`. The struct holds `DefaultConfig`, where the permission policy goes, and `Configs`, a slice of `anthropic.BetaManagedAgentsAgentToolConfigParamsUnion` for settings on individual tools.

**2. A project is on a Go SDK release older than 1.72.0. Can it use the `auto` permission policy?**

Not until it upgrades, since `auto` needs 1.72.0 or later. After upgrading, `DefaultConfig` takes an `anthropic.BetaManagedAgentsAgentToolsetDefaultConfigParams` whose `PermissionPolicy` is:

```go
anthropic.BetaManagedAgentsAgentToolsetDefaultConfigParamsPermissionPolicyUnion{
    OfAuto: &anthropic.BetaManagedAgentsAutoPolicyParam{},
}
```

Under this policy a call can pause for approval. Unwatched runs should answer `deny`, and no code should answer `allow` to every paused call.

**3. How does a session ask for one particular version of an agent?**

It passes the ID and version together to `client.Beta.Sessions.New`:

```go
Agent: anthropic.BetaSessionNewParamsAgentUnion{
    OfBetaManagedAgentsAgent: &anthropic.BetaManagedAgentsAgentParams{
        ID:      agent.ID,
        Version: anthropic.Int(agent.Version),
    },
},
```

Go SDK 2.16.0 and earlier spell the field `OfBetaManagedAgentsAgents`.

**4. In `anthropic.BetaSessionNewParams`, which of `EnvironmentID` and `Title` is wrapped in `anthropic.String`?**

Only `Title` is, as in `Title: anthropic.String("Quickstart session")`. `EnvironmentID: environment.ID` takes the existing environment's ID as a plain string.